To let a user choose one option from a list inside the chat, an MCP tool can return text content built with `JSON.stringify({ items: [{ id, label, sub? }] })`, in which `sub` may be left out. A widget turns each item `it` into a clickable `li`, and a click reports the choice as a user message:

```javascript
li.addEventListener("click", () => {
  app.sendMessage({
    role: "user",
    content: [{ type: "text", text: `Selected: ${it.id}` }],
  });
});
```

This is the picker (single-select list) template from the `build-mcp-app` skill in the `mcp-server-dev` plugin.